Tool names such as `financial`, `disclosure`, `calendar`, `information`, `footprint` and `flow-of-funds` belong to a Claude connector for Indonesian stock market data. The same tool list has `broker-stalker`, `broker-stalker-list`, `candle-brokers`, `inventory-broker` and `intraday-inventory`, as well as `above-one-percent`, `above-five-percent`, `insider` and `free-float`. The connector that exposes all of these to Claude is Invezgo, listed in the Claude marketplace.